# Worked example: a pull request review task in Claude Code

Priya builds a cloud scheduled task (formerly a routine, a Claude Code feature in research preview) that runs on Anthropic's cloud. It has two repositories, `web-app` first and `shared-lib` second, and two triggers: a nightly schedule and a GitHub pull request event. Her prompt names no branches.

**The nightly run.** Both repositories are cloned, as on every run. Since the prompt doesn't specify otherwise, Claude starts from each default branch.

**The pull request run.** A colleague opens a non-draft pull request from a branch inside `web-app`, and the trigger fires. The pull request's repository is the task's first repository, so `web-app` starts from the pull request's head commit. `shared-lib` still starts from its default branch.

**Approvals.** Each run starts a new session, which begins in auto mode: a classifier model allows or blocks the actions that would otherwise wait for Priya. Had her organization turned auto mode off, or had the task's model not supported it, the run would have kept the permission mode it launched in.

**The push.** Claude writes a fix and pushes it to a branch prefixed with `claude/`. Priya could send the work to another branch by saying so in the prompt.

**An expired connection.** Later, her GitHub connection expires, and the task skips the runs that come due. She reconnects after two days, inside the 72-hour window, and the task resumes with no further action. Had she waited four days, the task would have turned off, and she would have needed to turn it back on after reconnecting.